A brand manager finds that the company's default design system in Claude is no longer the one her team chose. She suspects that someone edited it, yet the artifact looks untouched when she opens it.

The Compliance API records the more likely cause as `claude_artifact_type_default_updated` (`ClaudeArtifactTypeDefaultUpdated`). The activity means that an organization's default artifact for an artifact type, such as its default design system, was set or cleared.

```http
GET /v1/compliance/activities?activity_types[]=claude_artifact_type_default_updated
```

`action` is `"cleared"`, `"set"` or `"unspecified"`. `scope` says whose default changed and is `"org"` or `"unspecified"`. `actor` identifies who made the change. Neither artifact named in the activity is itself modified, which explains how the default can change while her team's design system stays exactly as it was.